**For a transcription bot that sits in our existing Zoom meetings, I was going to use the Video SDK. Good choice?**

Not according to the meeting-bots guide in the partner-built Zoom plugin for Claude. It says to choose the Zoom Meeting SDK for joining existing Zoom meetings and for transcription bots, and your project is both of those. The guide recommends the Video SDK for two other cases: custom video sessions that you control, and BYOS recording. Its comparison also shows the Video SDK joining Video SDK sessions rather than Zoom meetings, whereas the Meeting SDK is the one that joins Zoom meetings.